# Worked Example: Sizing a Blood Pressure Trial with the Clinical Trial Protocol Skill

Suppose a researcher is drafting a superiority trial with the clinical-trial-protocol skill from Anthropic's `anthropics/life-sciences` repository. The primary endpoint is "Mean reduction in systolic blood pressure at 6 months", which is a continuous endpoint because it measures a mean change. The researcher confirms an expected effect size of 5 mmHg and a standard deviation of 15 mmHg, and declines to customize the optional parameters.

Step 4 of the skill tells Claude to display a notice first, headed "Calculating Sample Size". It says that the run will calculate the sample size per arm, adjust for expected dropout, generate assumptions for the statistical part of the protocol, and save the results. Because the researcher kept the defaults, alpha (the Type I error rate) is 0.05, power is 0.80 and the dropout rate is 0.15:

```bash
python scripts/sample_size_calculator.py \
  --type continuous \
  --effect-size 5 \
  --std-dev 15 \
  --alpha 0.05 \
  --power 0.80 \
  --dropout 0.15 \
  --design superiority \
  --output waypoints/02_sample_size_calculation.json
```

After a successful run, Claude reports three figures to the researcher: the sample size per arm (`n_per_arm`), the unadjusted total (`n_total`) and the total adjusted for dropout (`adjusted_n_total`). The adjusted total is presented as the final enrollment target, and the message notes that the results will be incorporated into Section 9.2 (Sample Size Determination) of the protocol.

Claude is then told to read `waypoints/02_sample_size_calculation.json`. From it, Claude extracts the endpoint type, `n_per_arm`, `n_total`, the dropout-adjusted sample size and every input assumption. For this trial, those assumptions are effect_size, std_dev, alpha, power and dropout.